Working out what a search-enabled Claude API call cost takes both its token counts and its number of searches, and one response object supplies all of them:

```json
{
  "usage": {
    "input_tokens": 105,
    "output_tokens": 6039,
    "cache_read_input_tokens": 7123,
    "cache_creation_input_tokens": 7345,
    "server_tool_use": {
      "web_search_requests": 1
    }
  }
}
```

Four token fields cover input, output, cache reads and cache creation. The single search is listed as `web_search_requests` under `server_tool_use`. A call that used the web fetch tool would show `web_fetch_requests` in the same place.